**Q: We run Claude Tag sessions on our own runners. Where do the credentials come from when Claude calls our internal APIs?**

In a Claude Tag self-hosted environment, sessions run on runners inside your network, and they use the connectors an admin adds only through a self-hosted Agent Proxy. That proxy can attach a credential to a session's request from three places:

1. The proxy's own secrets file, whose entries tell the proxy where to read each secret.
2. The proxy's own cloud identity, on AWS or Google Cloud.
3. Credentials saved in your organization's settings, which Anthropic stores.

The third source puts the credential in Anthropic's storage. With the first, the proxy reads the secret itself, and with the second it acts as its own identity.